**Our on-call alert fired for an `overloaded_error` that mentions my credit token**

*We page someone whenever a Claude API fallback credit retry gets rejected. Last night's alert wasn't a 400. Is our request broken?*

This alert probably doesn't need a human. Fallback credit (beta, header `fallback-credit-2026-07-01`) lets you retry a refused request on another model with the token from the refusal. Its token errors are 400 `invalid_request_error` responses, with a single exception:

```text
fallback_credit_token: redemption temporarily unavailable
```

That one arrives as a 529 `overloaded_error` and means the token can't be checked at the moment. Leave the body and the token unchanged and send the request again before the token's 5 minutes run out. When you call through the SDK, it retries this status for you. Past 5 minutes the token has expired, so retry without it.